Setting up user profiles on the Claude API opens with two steps. First, create a user profile for each end customer (a customer who uses Claude through your product or platform) and send that profile's ID on every request you make for them. Second, check that your end customers' requests carry a user profile ID. A third step applies if you offer your end customers zero data retention (ZDR) in promptable offerings on certain models.